**Q: I'm one developer, not an admin. Any way to try Claude Ship on my own changes?**

Yes. Use the `/ship` command, which began rolling out in Claude Code and the desktop app on November 23, 2026. When a change is ready, run:

```
/ship
```

Claude then pushes the change, opens the pull request, reviews it, and works on feedback and failing checks to help get it ready to merge. The command does not override your project's controls. What can actually merge depends on your own permissions and on the repository's branch rules. Anthropic's suggested starting point for developers is to update Claude Code and run `/ship` on the next change.